Inscribe's Claude-powered AI tools expand access to financial products for underserved populations, according to Anthropic's case study, by reducing reliance on traditional credit metrics. CTO Conor Burke described the aim this way: "We're working towards increased fairness in financial services, opening doors for thin-file, unbanked, and credit-invisible individuals who are creditworthy but often overlooked." He presented this fairness as something the company is working toward.